Three volunteers maintain the Claude agent behind a food bank's shift-signup helper, each from a different computer and often weeks apart. They worry that one of them will pull in newer tooling and discover that the shared configuration no longer matches what it expects.

The worry is reasonable, because the Anthropic Terraform provider is in beta. During the beta, its resource types, such as `anthropic_beta_agent`, and the arguments those types accept can change.

The remedy is to commit the Terraform lock file to the repository next to `main.tf`. With the lock file under version control, the volunteers choose the moment at which provider changes are adopted. They can pick a quiet week, take the changes on purpose, and look over the `terraform plan` output together before running `terraform apply`.